**Carving an exception out of a denied read path**

To let the Claude Code sandbox read one folder inside a blocked directory, an administrator first denies the wider path and then re-allows the folder. For instance, `"denyRead": ["~/"]` blocks the home directory and `"allowRead": ["~/projects"]` opens the projects folder again. The second key acts only on paths that are otherwise denied, whether by a managed `denyRead` or by the credentials that Claude Code hides by default. That re-allowing key, located under `sandbox.filesystem`, is `allowRead`.